**Can counting tokens fail on documents or images?**

*I figured the Claude API's token counter just tallies things up, so attachments couldn't trigger an error there. My request with a document got a 400, though. Is that even possible?*

It is possible. The `POST /v1/messages/count_tokens` endpoint counts the tokens in a Message, including tools, images and documents, and it has error codes of its own for documents and media. The two to know are `document_text_limit_exceeded` and `media_processing_failed`, both returned with HTTP status 400.

The endpoint uses status 400 for many other codes as well, so the status doesn't prove that the document is the cause. Check `error.details.error_code` in the response body to confirm which code you received.